The quote-build skill of Claude for Manufacturing tells Claude to say clearly when a genuinely new part has no comparable earlier job, and not to produce a confident number from nothing. Claude turns to the hours ladder, the ranked list of bases for estimating hours. It uses the confirmed geometry estimate where one exists (rung 3) and first principles only where nothing better is available (rung 4). On either rung, each operation is labelled with its rung and names what would firm it up, and setup and run hours stay split.